Anyone who tries to launch a scan in the old Claude Security, or simply to open it, will find that neither action is possible anymore. The reason appears in the Claude changelog under the date November 23, 2026, in an entry titled "Earlier Claude Security version retires." That entry records that Anthropic has retired the earlier version, which closes it both to access and to new scans.